Legal and financial documents contain nuances that a simple summary may miss. The Claude Cookbook guide "Summarization with Claude" raises this caution after running a sample sublease agreement through `claude-sonnet-5-5` with a prompt that asks only for bullet points covering the main ideas and key details. The result is a straightforward overview, though not necessarily one with everything such documents call for. The guide's name for this first method is basic summarization.